**`the prompt lost focus` and `the terminal detached`**

`dictation stopped: the prompt lost focus` appears in the Claude Code footer when a tap-mode voice recording, one started with a single tap, ended because a panel such as the model picker opened or because the user opened the transcript viewer. `dictation stopped: the terminal detached` appears when the recording ended because the last remaining terminal detached from a background session.